**Reading a Resumable Messages response that hit its output limit**

A Resumable Messages response (Claude API, beta) that pauses at its output limit reports the pause in four places. Its `stop_reason` is `max_tokens`. Its `content` holds the blocks that were completed, such as a `thinking` block. Its `incomplete_content` holds the unfinished part, such as an `incomplete_text` item. Finally, `stop_details.resumption` has the type `available` and carries the resumption token, which a later request uses to continue the turn.